Workspace limits restrict a workspace, which is not the same as restricting a team. On Claude Models on Google Cloud (Anthropic managed), IAM roles granted on a Google Cloud project let their holders use all of the project's workspaces, so a team can spend in workspaces other than the limited one. Containing that team's spend takes two steps: give the team its own Google Cloud project, then set a limit for the Anthropic organization belonging to that project.